Mei set up Anthropic's example desk pet for Claude, and her daughter has declared the creature on the screen boring. Mei would like a different one without drawing any artwork, and she hopes the pick will stick.

The claude-desktop-buddy firmware already includes eighteen ASCII pets, which are characters drawn from text. Each has seven animations: sleep, idle, busy, attention, celebrate, dizzy and heart. Whichever pet she chooses can therefore doze while the bridge to the Claude desktop app isn't connected and look alert when an approval is pending.

To browse, Mei holds A, the front button, to open the menu and selects "next pet". That option cycles through the pets with a counter. The choice persists to NVS, the on-device storage that also backs the firmware's stats and settings.